A live forecast of the context window can be shown above the prompt in Claude Code by one of the three mods in Anthropic's anthropics/claude-code-playground repository on GitHub. Mods are plugins with a hooks module that are able to draw their own UI, and the repository shares them as-is. The mod responsible for this forecast goes by the name `token-weather`.